An epidemiologist preparing a grant report has been embarrassed before by a reference that did not support its sentence and by a percentage nobody could trace. She wants such errors caught before she reads a draft, not after she sends it.

Claude Science, which Anthropic offers in beta inside Claude, includes a background reviewer for this purpose. Before the user sees results, the reviewer can look for claims that it cannot trace to evidence and flag what it finds. Anthropic names three kinds of problems it flags: incorrect citations, untraceable numbers, and figures that do not match their underlying code. In her case, a wrong reference, an orphaned percentage or a chart that drifted from the code behind it are the kinds of issues the reviewer is meant to raise.